Diego, a data engineer, is testing `@modelcontextprotocol/server-filesystem` in the MCP Inspector web client. He wants to tell the server from the client side which project folder it may work in, and then check that the server really asks.

The **Roots** setting does this. He opens **Server Settings** from the server's row on the Servers screen and enters the roots that the Inspector should advertise through the `roots` client capability. This particular server calls `roots/list` to learn its allowed directories, so it picks up what he configured there. To confirm the exchange, Diego looks at the **Protocol** tab, which is always shown and holds the JSON-RPC transcript of requests, responses and notifications. The setting is per server, so each entry in his list has its own roots.